A podcast network's publishing pipeline should move to its next step once an agent finishes writing show notes. Right now a loop asks "done yet?" every thirty seconds, all night, for each episode in the queue, and nearly every answer is no.

Webhooks in Claude Managed Agents reverse the direction of that traffic. They send notifications to your HTTPS endpoint when events happen in your Managed Agents resources, and a change in a session's status is one such event. The network exposes an endpoint over HTTPS to receive the notifications. When the show-notes session changes status, the notification arrives there and the pipeline can react to it, so the polling loop can be switched off.